The `us-gov.` prefix belongs at the start of Amazon Bedrock inference-profile IDs when Claude Desktop on 3P (third-party inference) uses an AWS GovCloud (US) region, meaning a region that matches `us-gov-*`. It takes the place of the `us.` prefix seen in IDs such as `us.anthropic.claude-sonnet-5`. The firewall allowlist also needs attention in these regions: the hosts to allow for the app are the FIPS endpoints for Amazon Bedrock.